**Q: A friend told me the Headstart founder once built a whole iPhone app with Claude from nothing but screenshots. True, or a tall tale?**

It matches what she said. Nicole Hedley, co-founder of the AI-native software development company Headstart, is quoted in Anthropic's case study: "I built an entire iPhone app for a client on Friday just using screenshots. It's absolutely mind blowing to me." The case study gives this as its example of rapid application development with Claude, saying that Hedley can build entire applications in a fraction of the traditional time. It is her own account, and it doesn't identify the client, the app or the Claude model version she used.